**Worked example: where the Clio plugin stops to ask**

Consider an associate who uses the Clio plugin in Claude for a morning's work on one matter. The session shows the points at which the user keeps control.

The associate begins by asking for the matter's status, parties and deadlines. These come from the firm's records in Clio Manage, where the plugin can also find documents and notes and review tasks and the calendar. According to the plugin's marketplace listing, matters and firm data stay securely governed in Clio, and Claude reaches only what the associate's Clio permissions allow.

Next comes a difficult legal question, which the associate hands to Vincent, Clio's legal AI agent. Vincent plans the research itself and reads the sources while Claude shows how the work is progressing. If a step needs the associate's approval, Claude asks before Vincent takes it. The research ends in an answer with citations.

Finally, the associate asks to log time, another thing the plugin can do in Clio Manage. The rule for firm records applies whenever one is to be created or changed: Vincent asks first, and Claude puts Vincent's request to the user.

Two kinds of check appear in this session. One covers steps in Vincent's work that need approval, and the other covers creating or changing a record. Both reach the user through Claude. The plugin's tools for live conversations and approvals are `get_live_conversation`, `get_live_conversation_event`, `respond_to_interruption`, `list_approval_keys` and `stop_conversation`.